Printing Claude's answer in Python requires a loop, because a Claude API reply arrives as a list of content blocks and not as one string. Go through the blocks one at a time, keep those where `block.type == "text"`, and output `block.text`. With the Anthropic Python SDK, the list to iterate is the `content` attribute of the object returned by `client.messages.create`. If that object is stored as `message`, the attribute is `message.content`:

```python
for block in message.content:
    if block.type == "text":
        print(block.text)
```